Yuki keeps long Claude Code conversations open through days broken up by meetings. They rarely grow past 150,000 tokens, and she would like them compacted while she is away.

Idle compaction is on by default for conversations that meet its conditions, and it applies at a context size of `200000` tokens by default. In Claude Code v2.1.290 or later, `CLAUDE_CODE_IDLE_COMPACT_MIN_TOKENS` moves that threshold:

```bash
export CLAUDE_CODE_IDLE_COMPACT_MIN_TOKENS=120000
claude
```

The variable accepts a positive whole number and ignores anything else. The lowest threshold is `100000`, so a smaller value such as `50000` is raised to `100000`. A teammate who wants no idle compaction at all turns it off with a different setting, by setting `idleCompaction` to `false`.